Binti, a child welfare technology company, integrated Claude into its own platform using the Claude Platform. The integration is meant to help social workers make more informed decisions and spend less time on administrative work. In Anthropic's customer case study, Binti's industry is listed as "Beneficial Deployments," and Anthropic's work with the company is described as an important partnership in social services that forms part of the broader "AI for Good" initiative.